**Sending a reminder to a Claude model that takes no system messages**

A reminder can still reach a Claude model that doesn't accept system messages partway through a conversation: write it as a text block inside the user message. Whether that fallback is needed depends on both model and platform. Provided the platform supports the feature, all models with preserved thinking, such as Claude Opus 5.6 and Claude Sonnet 5.6, take a `role: "system"` message within `messages`. The feature is called mid-conversation system messages.